To find a request that Claude made to Jira or Confluence, look in Atlassian's audit log. Suppose someone asks Claude Tag in a channel to read an issue by key, and Claude fetches it from the Atlassian Cloud site through the Jira & Confluence connector. The entry for that call appears under the account whose email address and API token were entered in the connect form, which is the dedicated Atlassian account set up for Claude.